Reusing a long product manual across many Claude requests is a case for prompt caching, which works on Amazon Bedrock's `bedrock-runtime` endpoint under one condition: you mark the caching yourself. A request ported from elsewhere that relies on a top-level `cache_control` field for automatic caching needs rewriting, since Bedrock's `bedrock-runtime` doesn't support that field. The supported replacement is explicit cache breakpoints.